**Cloud account identifiers for a customer-held EFS bucket**

The cloud account identifier is one of the details that a customer gives you before you register their bucket with Enterprise Frontier Safeguards (EFS) on Claude Platform, and it varies by cloud.

- **Amazon S3:** the AWS account ID.
- **Google Cloud Storage:** the Google Cloud project number and the project ID, both of them.

Whichever cloud they use, the customer adds a new bucket name and the region for that bucket.